A cost estimate keyed only on a family name such as "Sonnet" can miss by more than 200 tokens per tool-enabled Claude API request. Under a `tool_choice` of `auto` or `none`, Claude Sonnet 5.6 takes 285 tokens and Claude Sonnet 5.5 takes 286, while Claude Sonnet 5 takes 354 and Claude Sonnet 4.6 takes 497. The quantity that varies by version is the tool use system prompt, which the API includes automatically to enable tool use. These counts assume one or more tools in the request.